**I've written BigQuery SQL for years and I'm wary of tools that fire off queries behind my back. I assume the Google BigQuery - Automations.app plugin for Claude runs the SQL it drafts as soon as it's ready, right?**

No, it does not. The Claude marketplace listing for Google BigQuery - Automations.app states "no automatic query execution." The plugin works from material about your data instead: schemas, redacted exports or authorized metadata. From those inputs it plans and reviews GoogleSQL reporting, estimates query cost and audits metadata. If you give it a schema and ask for an ecommerce report, it can help plan or review the query, but it won't execute that query automatically.